Task 5, Report Assembly, is the last step of the initiating-coverage skill in Anthropic's anthropics/financial-services repository. It writes and assembles the final DOCX equity research initiation report from four inputs. Task 1 supplies the company research document of 6-8K words. Task 2 supplies the Excel financial model with all 6 tabs. Task 3 supplies the valuation analysis with its price target and recommendation. Task 4 supplies a zip file holding 25-35 PNG/JPG charts and a chart index.